Merchant writes in anthropics/commerce-agents stay staged until a person approves them, and applying and discarding each have a gate. Those two gates share a file with the wording of the staging reminder, with listing and campaign provenance, and with the options hold, the rule that a family listing gets priced and restocked variant by variant. To find any of these in the merchant agent's `merchant_agent` package, the file to open is `gates.py`.